A developer named Tomás has inherited an insurance-claims agent and has no idea whether anyone ever measured it. He wants to know where such measurements might be hiding.

The Baseline step of Anthropic's single-agent-loop-kit skill gives Claude a list of places to search: eval directories, test suites that call the agent, CI jobs, golden sets, labelled transcripts and dashboards. For each find, Claude is to note what it measures and whether it tests the whole system end to end or only one subagent. The list goes into `single-loop/PLAN.md` under "Evals", together with any gaps noticed, such as a rule nothing checks or a common path with no task.

If Tomás's repository turns up nothing, the work continues. The skill treats that as a normal place to start: Claude writes "none found, built in this step" under "Evals" and moves on to filling the gaps.